"Allow delete?" is all that the approval pop-up says in a wedding-planning app, and the planner cannot tell whether a calendar entry or a guest-list row is at stake. The agent reaches both services through separate MCP tool servers, and the Rust code shows only the tool's name.

Claude Managed Agents (beta) supplies the missing piece. In the Rust SDK, an `AgentMcpToolUse` event has `mcp_server_name` alongside `name` and `input`, so approval logic can identify a tool by server and name together. Below, `approve` is the developer's function that asks the planner, and `confirm` is a helper that sends `BetaManagedAgentsEventParams::user_tool_confirmation` with `Allow` or `Deny`:

```rust
// Event = BetaManagedAgentsStreamSessionEvents
// Permission = BetaManagedAgentsAgentEvaluatedPermission
Event::AgentMcpToolUse(call) if call.evaluated_permission == Some(Permission::Ask) => {
    let name = format!("{}/{}", call.mcp_server_name, call.name);
    confirm(&call.id, approve(&name, &call.input)).await?;
}
```

If no planner is watching the run, `approve` should deny.